Redirect URI attestation is a key benefit that Model Context Protocol (MCP) proposal SEP-991 (created 2025-07-07, Final and kept for history) attributes to Client ID Metadata Documents, the JSON files hosted at a client's HTTPS client_id URL. The document cryptographically binds redirect URIs to the client identity via HTTPS. Servers can therefore trust that the listed URIs are controlled by the client and not supplied by an attacker, which prevents the redirect URI manipulation attacks common with self-asserted registration. The protection has a limit: these documents alone cannot prevent localhost URL impersonation.